Is validation still needed once a prompt lets Claude admit uncertainty, demands quotes and citations, and restricts it to the supplied documents? Yes, and the same holds after reviewing summarized thinking, comparing repeated runs or refining an answer through follow-up prompts. Critical information should always be checked, above all for high-stakes decisions. The reason is that these hallucination-reduction techniques significantly lower, but never fully remove, the chance of text that is false or inconsistent with the context.